**Comparing the three topic areas at Code with Claude Tokyo**

Anthropic's event page for Code with Claude Tokyo, a developer event scheduled for 10 June 2026 in Tokyo, listed three topic areas. They differ in subject and in who was named as presenting.

| Topic area | Subject | Presenters named in the description |
|---|---|---|
| Research | What today's models can do and where they are headed | The Anthropic researchers and engineers building the models |
| Claude Platform | How teams build production-grade agents on the Claude Platform | The engineers behind the platform and the companies shipping with it |
| Claude Code | How teams run Claude Code at scale | The description lists subjects and names no presenters |

Research looks at the models, while Claude Platform and Claude Code look at how teams work with those products. Of the three descriptions, only Claude Platform mentions companies shipping with the product alongside the engineers who build it.

Claude Code has the most itemized description. Under the heading of running Claude Code at scale, the page named long-horizon tasks, multi-repo work, parallel agents, and the infrastructure around them.

The Tokyo page also showed two Anthropic product leaders whose titles match two of the areas. Angela Jiang was listed as Head of Product for Claude Platform, and Cat Wu was listed as Head of Product for Claude Code.